To start video, stop it or change cameras in a C++ app built on the Windows Zoom Video SDK, call `startVideo()`, `stopVideo()` or `switchCamera(deviceId)`. To hear about video events, override `onUserVideoStatusChanged` in the delegate, the app's event-callback class. All three methods belong to one object, which `sdk->getVideoHelper()` returns: the `IZoomVideoSDKVideoHelper` singleton. This is how the Zoom plugin's video-sdk skill, a partner-built entry in Anthropic's knowledge-work-plugins GitHub repository, describes video control.

```cpp
IZoomVideoSDKVideoHelper* videoHelper = sdk->getVideoHelper();
videoHelper->switchCamera(deviceId);
```